A small studio generates long technical reports from sensor data. The drafts need a good outline, but paying a top model's rate for every page is too expensive, and the founder wants a rough idea of what a planning consultation would add.

The advisor tool (beta) on the Messages API divides the work this way: a faster, lower-cost executor model writes the report and consults a higher-intelligence advisor model for strategic guidance. Advisor output is typically 400 to 700 text tokens, or 1,400 to 1,800 tokens in total once thinking is included. Those tokens are billed at the advisor model's rates.

The savings come from who writes the final output. The advisor supplies a plan or course correction and doesn't generate the full report. The executor produces that text at its lower rate. To use it, add a tool of type `advisor_20260301` to `tools` with the beta header `advisor-tool-2026-03-01`.